# A conversation about giving a support team `Get*` on Claude Platform on AWS

Priya and Tom were deciding which AWS IAM permissions their support staff should hold on Claude Platform on AWS, where each API route is authorized by an action in the `aws-external-anthropic` namespace.

"I'd attach `AnthropicReadOnlyAccess`," Tom said. "They check whether a batch finished, and that's all."

Priya pointed out that the policy contains a `Get*` wildcard, as do `AnthropicInferenceAccess` and `AnthropicLimitedAccess`. "That matches `GetBatchInference`, which is one action for two routes. It reads the metadata at `GET /v1/messages/batches/{id}`, and it also downloads the output from `GET /v1/messages/batches/{id}/results`."

"What about cancelling or deleting a batch?"

"Those have their own actions, `CancelBatchInference` for `POST /v1/messages/batches/{id}/cancel` and `DeleteBatchInference` for `DELETE /v1/messages/batches/{id}`. Browsing the collection at `GET /v1/messages/batches` is `ListBatchInferences`, with a plural ending."

Tom asked what else the wildcard reached. Priya named three things. `GetFile` returns file bytes from `GET /v1/files/{id}/content` in addition to metadata. `GetSkill` returns skill bytes from `GET /v1/skills/{id}/versions/{version}/content` along with skill and version details. `GetSession` opens a session's conversation history.

"All of the history?"

"It authorizes `GET /v1/sessions/{id}` and, beneath that path, `/events`, `/events/stream`, `/resources`, `/resources/{id}`, `/threads`, `/threads/{id}`, `/threads/{id}/events` and `/threads/{id}/stream`. Each thread's events are readable. Anyone holding `AnthropicSelfHostedEnvironmentAccess` has it too, since that policy grants `GetSession` by name."

Tom updated the role description to say that support staff could download results, files and skills and read conversations.